**Q: Our labeling format, inherited from another vision pipeline, wants 0 to 1000 coordinates. How should the Claude API prompt be worded?**

Word it to request absolute pixel coordinates, for example "Give the bounding box in absolute pixel coordinates," and do the conversion in your own code. Claude does poorly when asked to produce normalized values such as 0 to 1000 itself. The pixels refer to the image Claude processed, so normalize against the resized dimensions, never the size padded to a multiple of 28:

```python
x_norm = x * 1000 / resized_width
y_norm = y * 1000 / resized_height
```

When the image is within the model's limits (2576 px and 4784 visual tokens on Claude 4.7 and later, 1568 and 1568 on other models), the resized dimensions are simply your image's own.